**A capability that arrives with a Claude Desktop update**

Administrators of an Amazon Bedrock deployment won't find a dedicated setting that turns on or off the ability to continue a host's saved Claude Code sessions. Availability follows from the installed release, 6.28899.6 or later, and from the feature's conditions, such as a Linux or macOS SSH host that `sshHostAllowlist` allows and an `inferenceProvider` of `bedrock` or `mantle` with no proxy or gateway address. Where all the conditions are met, updating Claude Desktop is enough to give users the command, which is `/resume`.